**Q: Hi! I'm about to kick off the Claude Security plugin's attack surface analysis. I'm guessing I shouldn't edit files in that checkout while it's going, right? Anything else to watch for?**

You're right: leave the checkout as it is while the analysis runs. A change to it normally stops the analysis after the stage that is currently running, and it makes the report read `unverified`. Two other precautions apply to the attack surface analysis in the Claude Security plugin for Claude Code. Run it in auto mode, and keep Claude Code open until the analysis has finished. Since a run can take one to two and a half hours, that is how long the session may need to stay open and the checkout untouched.